**If the signing key for workload authorization grants leaks**

The signing key is what a self-hosted Claude Managed Agents server uses to sign workload authorization grants (beta), and whoever holds it can sign as any agent. If it leaks, immediately follow each leak rule for setting up the issuer; the receivers in those rules include authorization servers. Then have each authorization server revoke your agents' tokens. A revoked token can still work until expiry.